# How usage is counted in the unified Claude experience

The unified Claude experience puts chat and Claude Cowork into a single conversation. Claude can answer a quick question there, or take on multi-step work such as research, reports, spreadsheets, and presentations and return finished files. It is available on Pro, Max, and Ultra plans on web, desktop, and mobile, and on Team and Enterprise plans where **Chat and Cowork unified** is turned on.

Both kinds of work draw on the plan's usage limits. Everything a person does with Claude counts, from a one-line question to a long task that ends in a slide deck.

The amount consumed varies with the work. A longer task that searches the web, runs code, or creates files generally uses more than a quick question. Asking Claude to define a term and asking it to research a market and build a spreadsheet can happen in the same message box, but the second request will usually take a larger share of the plan's limits.

A transitional caveat applies to comparisons between accounts. While accounts are moving to the unified experience, usage may be measured slightly differently for accounts that have it and accounts that don't. Since even two accounts on the same plan can differ in whether the unified experience is enabled, their usage figures may not line up exactly. The message box shows which side an account is on: if it offers both **Chat** and **Cowork** options, the unified experience hasn't been enabled for that account yet.

To see where you stand, open **Settings > Usage**, which is at claude.ai/settings/usage.